A migration checklist for taking a Claude application to Microsoft Foundry should flag these items. Remove reliance on server-side `fallbacks`, which Foundry does not offer. Keep task budgets, with the understanding that they have beta status. Treat `thinking.block_binding` and `input_transformations`, together called thinking block-binding controls, as unverified on this platform. Finally, try a request with the `diagnostics` object on Foundry and check the result before counting on it, because cache diagnostics is unconfirmed there.